**Sizing `otlpAttrMaxChars` for whole bodies**

`otlpAttrMaxChars` sets the character limit for captured content in the OpenTelemetry export of Claude Desktop on third-party (3P), and it can be sized to keep inference request and response bodies whole. Find the largest `body_length` among events where `body_truncated` is `"true"`, then set the key slightly above it. Two checks come before the change. The backend must accept attribute values of the new length. The collector's request size limit must be a few times the longest body, because one export request can carry several bodies, and because the key counts characters while the collector counts bytes.